Sunil watches Claude run a quick `curl -d` command against a Google API from his team's Slack channel. The data is harmless, yet the reply is HTTP 403 with a reason beginning "request blocked: this credential has restrict_credential_minting set, so a POST with a form body is refused".

The cause lies in how the request was labeled. In Claude Tag, the team's Google Cloud identity was connected with **Block requests that mint new credentials** selected, and Claude sent a `POST` labeled as a form. `curl -d` applies that label unless the command sets another `Content-Type`.

Sunil can fix this from the thread. He asks Claude to send the body as JSON with this header:

```
Content-Type: application/json
```

If the body is something other than JSON, he asks Claude to send it with the body's real content type instead.